A volunteer developer is starting a grant-proposal drafter for a housing charity. She wants Anthropic's top tier of models, so she copies the model name from an older repository and finds `claude-fable-5`. The call works, and she wonders whether that is the right choice.

It works because Claude Fable 5 is still served and selectable by id, as are Claude Mythos 5 (`claude-mythos-5`) and Claude Fable 5.1 (`claude-fable-5-1`). For a new project in this tier, the preferred ID is `claude-fable-5-2`. An organization that Anthropic has verified for Mythos access can use `claude-mythos-5-2` instead. The charity has no such access, so she picks Claude Fable 5.2. Model IDs must be exact, since a guessed one causes an API error, and the Python SDK can confirm hers:

```python
m = client.models.retrieve("claude-fable-5-2")
m.display_name
```